Memory download and sync, tool dispatch, lease heartbeat and force-stop on exit are all handled by a single SDK call, `EnvironmentWorker.handle_item()`. In the docker-memory demo from Anthropic's claude-quickstarts repository, the call is made after extracting the sessions token from the work item's secret, in an image based on `python:3.12-slim` that adds version 1.9.0 or later of the `anthropic` SDK plus `rg`, `git`, `curl` and `jq`. The script that makes it is `worker.py`.